Step 7 (Audit) of the `/claim-chart` skill in Anthropic's claude-for-legal repository runs in the review sub-mode of patent charting, selected with `--review`. For each row of the chart, Claude is told to ask five questions. Is the mapping supported? Is the pin cite accurate? Is the element fully accounted for? What is the strongest counter? What is the rebuttal opportunity? The output is one verdict per row (`supported`, `weak` or `unsupported`) plus the chart's vulnerabilities.